Kwame watches several Claude Code background sessions from one terminal. Sometimes he needs a quick look at one, sometimes the whole conversation, and he wants the keystroke for each.

Agent view, opened with `claude agents`, covers both. `Space` opens or closes the peek panel for the selected session, where he can check on it and reply. `Enter` or `→` attaches, which replaces the list with the full interactive session. `Alt+1` to `Alt+9` attach directly to session 1–9 in the focused session's directory.

For a new task he wants to follow from the start, `Ctrl+Enter` dispatches the prompt and attaches immediately. That key works only in terminals where the shortcut overlay lists `ctrl+enter to start and open`. Pressing `?` shows the overlay with shortcuts in context, which is worth checking because agent view is in research preview and its shortcuts may change.